# Reading notes: observations and forecasts in the 2026 Agentic Coding Trends Report

Anthropic's 2026 Agentic Coding Trends Report mixes statements about what has already happened with predictions for 2026. These notes separate the two for three of its topics.

## Stated as observed

**Task length.** Early agents handled one-shot tasks of a few minutes at most, like fixing a bug, writing a function or generating a test. Full feature sets produced over the course of several hours had arrived by late 2025.

**Usage among engineers.** In Anthropic's internal studies, engineers reported significant productivity gains and said they used AI in roughly 60% of their work. They also reported that only a small fraction of their tasks could be handed over completely, or in the report's phrase, that they could "fully delegate" only that fraction. The report calls this "the collaboration paradox" and explains it by saying that effective AI collaboration requires active human participation. Both results are self-reports from engineers.

**A tool for non-developers.** Cowork is designed for non-developers to automate file and task management. The report cites it as a signal that coding's spread beyond engineering is already underway.

## Stated as predicted

**Days-long work.** Trend 3, "Long-running agents build complete systems," forecasts that agents in 2026 will work for days at a time on entire applications and systems, with minimal human intervention focused on strategic oversight at key decision points.

**Wider language support.** Trend 5, "Agentic coding expands to new surfaces and users," forecasts that language barriers disappear as support reaches less-common and legacy languages like COBOL, Fortran and domain-specific languages. This would enable maintenance of legacy systems and remove adoption barriers for specialized use cases.

**New users.** The same trend expects new form factors and interfaces to open agentic coding to non-traditional developers in fields like cybersecurity, operations, design and data science.